`client.messages.parse()` sits in the middle of a three-step pattern in the Anthropic Python SDK for structured outputs, the feature that makes a response follow a JSON schema. First comes a Pydantic model, then the call with `model`, `max_tokens`, `output_format` and `messages`, and last a read of `response.parsed_output`.

```python
import anthropic
from pydantic import BaseModel


class Invoice(BaseModel):
    invoice_number: str
    total_amount: float


client = anthropic.Anthropic()
response = client.messages.parse(
    model="claude-opus-5-6",
    max_tokens=4096,
    output_format=Invoice,
    messages=[
        {
            "role": "user",
            "content": "Extract invoice data from: Invoice #12345 Total: $500.00",
        }
    ],
)
print(response.parsed_output)
```